Recovering from a stale ID depends on what an integration saved. In the Claude Tag API, a beta available only to Claude Enterprise organizations, removal or replacement can change an `slch_` channel ID, removal can change an `slws_` workspace ID, and the former value returns `404` from then on. A record keyed by that value points at nothing. A record that can be fed back into a filtered list request leads to the channel again. For that reason, key records by Slack's own IDs, the `workspace_id` and `channel_id` held in a channel object's `slack` field.